**`"${CLAUDE_PLUGIN_ROOT}"` in a shell-form hook**

`${CLAUDE_PLUGIN_ROOT}` resolves to the absolute path of a Claude Code plugin's installed version, so a hook can use it to run a script that ships with the plugin. In a shell-form hook the variable goes inside double quotes, escaped as `\"` in JSON. This `PostToolUse` hook runs `scripts/process.sh` from the plugin:

```json
{
  "hooks": {
    "PostToolUse": [
      {
        "hooks": [
          {
            "type": "command",
            "command": "\"${CLAUDE_PLUGIN_ROOT}\"/scripts/process.sh"
          }
        ]
      }
    ]
  }
}
```